A startup's only infrastructure engineer has set up a new metrics store. She wants to register it in Grafana from a script and then confirm that Grafana can reach it.

The grafana-api skill reference in Anthropic's claude-tag-plugins repository describes both calls in the Grafana HTTP API, where such a store is called a datasource:

```
POST /api/datasources
GET /api/datasources/uid/{uid}/health
```

`POST /api/datasources` creates the datasource. Its body varies by `type`, so she can't assume that a body written for one kind of store fits another. The fields to include are `type`, `name`, `url`, `access`, `jsonData` and `secureJsonData`, and `access` is either `proxy` or `direct`. Once the datasource exists, the `health` call with its `uid` tests the connection.